Content that arrives from a live webpage has to be treated as untrusted input, and a click or other action on such a page can have real effects. Both points apply whenever Claude reads and operates live pages in a browser that your application runs. On Claude Platform that arrangement is the browser use tool, so its security considerations deserve attention ahead of deployment.